Two coworkers at a publishing house have limited reading time and different goals. Mateo wants to teach Claude an editing routine that stands on its own. Yuki maintains an MCP integration that gives Claude tool access, and she wants to improve it. They ask whether both must read everything.

Anthropic's "Complete Guide to Building Skills for Claude" offers two paths. A skill is a folder of instructions that teaches Claude a task or workflow. Readers building standalone skills, like Mateo, should focus on Fundamentals, Planning and Design, and categories 1-2. Readers enhancing an MCP integration, like Yuki, should turn to the "Skills + MCP" section and category 3. The guide notes that both paths share the same technical requirements, and each reader chooses what is relevant to their use case. Mateo's skill and Yuki's skill therefore have to meet identical technical requirements.